When Claude behaves in a way that raises a safety concern, or when a safety mechanism in Claude makes the experience worse for a user, Anthropic wants to hear about it. What makes such a message useful is detail: Anthropic asks for enough information to reproduce the problem itself. The route for both kinds of feedback is Anthropic's safety issue reporting by email, which supports its work on making the models safer and more harmless.